**How the fto-triage skill configures itself**

The `fto-triage` skill belongs to the ip-legal plugin in Anthropic's claude-for-legal repository. It produces a freedom-to-operate (FTO) triage, a structured first look at patents that might block a product, and it is not an FTO opinion. Before any triage begins, the skill tells Claude to read the practice profile, a file written by the plugin's cold-start interview:

```
~/.claude/plugins/config/claude-for-legal/ip-legal/CLAUDE.md
```

Five things come out of that file. The user's role, lawyer or non-lawyer, changes the work-product header and the non-lawyer gate. The places where the practice is registered and where it enforces support a defensive-portfolio cross-check and supply jurisdiction defaults. The patent outside counsel entry is used for routing. The list of available integrations determines which searches can run. The last item is the decision posture on subjective legal calls, and here the skill fixes a limit: it never concludes "does not infringe."

An unfinished profile is recognizable because it still contains `[PLACEHOLDER]` or `[Your Company Name]`. In that case the profile-loading step has Claude offer two choices. The user can run `/ip-legal:cold-start-interview`, which the skill describes as taking 2 minutes, or can say "provisional."

Provisional mode replaces the missing profile with generic defaults: middle risk appetite, lawyer role, US jurisdiction and no playbook. Having no playbook means that Claude does the full analysis instead of matching against a position list. The reviewer note and every finding block carry the tag `[PROVISIONAL]`, and the output closes by inviting the user to run `/ip-legal:cold-start-interview` for results calibrated to their own practice.